`ANTHROPIC_LOG` is an environment variable that turns on logging in the Claude Python, TypeScript and Java SDKs. The output includes request and response detail, which helps when debugging the beta tool runner. Set it to `info`, or to `debug` for more verbose output. The Go, Ruby, C# and PHP SDKs don't read it.

```bash
export ANTHROPIC_LOG=info
export ANTHROPIC_LOG=debug  # more verbose
```